**The same kind of PowerPoint deck gave `found` yesterday and `not_checked` today. Is our Inference hooks setup broken?**

Not necessarily. `not_checked` in a file frame means Anthropic didn't read the Microsoft Purview sensitivity labels, or the read didn't finish. Anthropic can skip a read, and a read can be slow or fail. Label reads are part of the file checks beta for Claude Enterprise organizations, and while Anthropic pauses them, files that can hold a label give this answer. A file can also be built to make the read fail.

Your AI security server's rule must say what to do with it. Denying blocks harmless files at times. Allowing lets a labeled file through whenever a read is skipped or fails, as happens during a pause.